Picture a team that ships new integrations every month and adds each one's tools to its Claude API requests. If its tests show the wrong tool being picked more often after each addition, that falling selection accuracy is a reason to stop loading every definition up front. Steady growth of the library is a sufficient reason as well. Both situations call for the tool search tool, which discovers and loads tools on demand.